**Looking for a history edit that does not exist**

After adding system reminders, a team sees 400 responses from the Claude API and starts comparing old turns, suspecting preserved thinking (the check on Sonnet 5.5+, Claude Mythos 5.2 and other supporting models that binds reasoning to earlier messages). The turns match. In this case the reminder was appended right behind an assistant reply that ended in plain text. Only two predecessors are accepted: a user message, or an assistant message whose end is a server-tool result. The cause is a misplaced mid-conversation `role: "system"` message, not a binding failure.